# The grader in Claude Managed Agents Outcomes

Outcomes is a beta capability of Claude Managed Agents in which a writer agent produces an artifact and a grader agent checks it against a rubric you supply. The writer revises in response to the grader's feedback, and the cycle repeats up to a cap you set.

Two properties define the grader. The first is independence. The platform provisions it in a context window of its own, where it cannot see the writer's reasoning, so the writer has no way to talk it into a pass. The second is statelessness. Every iteration gets a fresh grader, which re-checks the entire artifact.

These properties do not make the grader strict by themselves. Strictness comes from the rubric, which must oblige the grader to produce evidence; otherwise it approves whatever it is shown. The original run of the Claude Cookbook Outcomes guide, published May 3, 2026, illustrated this with a brief on EV fast-charging economics. The rubric required that an operator's net income or loss be cited to a 10-K or 10-Q, "the SEC filing itself, not a press release". On the second pass the writer cited a sec.gov document that was an 8-K Exhibit 99.1, an earnings press release, and the grader rejected it. The third pass, citing the 10-K, was accepted with 7/7 coverage and 6/6 citations verified. Another run will likely give different results.

That brief is typical of the work Outcomes fits. The feature applies when what counts as good can be written down, and it applies most clearly to tasks that depend on attention to detail or exhaustive coverage.